`POST /v1/files`, the upload request of the Files API (in preview on self-hosted Claude Managed Agents servers), calls for specific buffering and idle settings on any proxy in front of the server. Buffering should be turned off, and the idle timeout should be longer than 10 minutes. These settings accompany the allowances for 500 MB bodies and 50-minute requests.